**We can't send the beta header for self-clearing system messages. What's the fallback for reminders?**

Without `mid-conversation-system-clear-at-2026-08-21`, send a plain system message in `messages` and leave it where it is:

```json
{
  "role": "system",
  "content": "Run the linter before you report that a task is done."
}
```

The trade-off is that a plain message never clears, so reminders pile up as the conversation grows. Pruning them yourself isn't safe on Claude models with preserved thinking, because deleting or rewording a system message makes the thinking after it invalid. Send one only when something has changed. If the model takes no system messages at all, use a text block in the user message.